**Q: Am I right that the clinical-trial-protocol skill in anthropics/healthcare covers pre-meds and supportive care, not only the study drug?**

Yes. When pre-medications are required, the skill's Step 3 intervention subskill has Claude list all of them. Each entry gives the drug name, dose, route, timing relative to the study intervention, and the rationale, such as preventing infusion reactions or nausea. Its examples are antihistamines, antipyretics, antiemetics and corticosteroids.

Supportive care medications, which manage expected toxicities, get their own list with criteria for use. That list includes growth factors (G-CSF, erythropoietin) and prophylactic medications, namely antiviral, antifungal or PCP prophylaxis.